Players of a tabletop campaign app talk to a game-master agent that sometimes asks another model how to rule on an odd spell interaction. The developer plans a "behind the screen" tab that prints each ruling tip word for word, and her mockup assumes there is always text to print.

That second model is the advisor in Claude Managed Agents: a model a session can consult mid-turn, enabled with `advisor: {type: "enabled", model}` in the agent's `multiagent` setting. Two properties of the feature shape the tab. First, the advisor feature has its own consultation threads, so the design has to treat consultations as threads. Second, what the advisor delivers can be plaintext or redacted. The tab therefore needs two states: one that shows the advice when delivery is plaintext, and one that simply notes a consultation when delivery is redacted.